**Claude Fable and Claude Mythos thinking on the Opus 5.5 and Sonnet 5.5 models**

Claude Fable and Claude Mythos models produce `thinking` blocks that neither Claude Opus 5.5 nor Claude Sonnet 5.5 reads when a client replays them after a model switch. The two differ on Opus reasoning. Claude Opus 5.5 reads blocks from Claude Opus 5, while Claude Sonnet 5.5 reads neither Claude Opus 5's blocks nor Claude Opus 5.5's. An unreadable block is dropped for that request, which still returns 200.